**Attributing a Claude API request to an end-user or resale customer**

When a platform calls the Claude API on behalf of one of its end-users, or for a company that it resells Claude access to, it can mark the call as belonging to that entity. Attribution is available on three kinds of request: Messages, Message Batches and token counting. The platform takes the `id` of the entity's user profile (a `uprof_...` string from the `UserProfile` record) and sends it in the header named `anthropic-user-profile-id`.